Twenty-four runs a day at 10 GiB each comes to 240 GiB, the daily storage that an hourly agent schedule adds when self-hosted Claude Managed Agents runs on Kubernetes with the default volume size. Every run of a scheduled deployment opens its own session, the server leaves that session unarchived after the run ends, and the volume stays until you free it. The setting that changes the per-session size is `sandbox.workspace.size`.